**Q: If the `db-reader` subagent in Claude Code has a hook that blocks SQL writes, why bother telling it about read-only access in the prompt too?**

In this example the prompt does the primary work and the hook is the backstop. The system prompt casts the subagent as a database analyst with read-only access who executes SELECT queries, and it ends with:

```
You cannot modify data. If asked to INSERT, UPDATE, DELETE, or modify schema, explain that you only have read access.
```

That instruction tells the subagent to refuse write requests. The `PreToolUse` hook, a script run before Bash calls, blocks a command that contains a common SQL write keyword anyway. The hook lets other writes through, so the subagent should also connect with a read-only database user.